Marisol keeps a small recipe site and usually updates it at home on her Mac. She also travels for work and would like Claude's help with her pages when she is away from that machine. Her site is a tinydot site, so she looks in the Claude marketplace for something that covers both situations.

The Tinydot plugin is listed there with an "Add to Claude" button. It lets a person write, edit, review and customize tinydot sites, and it offers two routes to them. One route is the tinydot folder on a Mac, which suits Marisol's evenings at home. The other is the tinydot connector, which works anywhere and connects to mcp.tinydot.com. Because the same plugin covers both routes, Marisol can work from the folder on her Mac and through the connector while she travels.